Midway through setting up a theater's box office assistant, the request linking its Claude workspace to an Amazon S3 bucket fails. The developer starts listing settings to restore by hand, unsure what broke or what changed.

The error answers both questions. For a failed Admin API attach of customer-owned storage in Enterprise Frontier Safeguards (EFS, in beta), `error.details.error_code` names the cause. The codes are `human_review_on_with_external_storage`, `approval_required`, `baa_confirmation_required`, `workspace_policy_violation`, `transcripts_storage_required`, `storage_not_attachable`, and `storage_profile_mismatch`.

A request that fails with one of these codes changes nothing, unless the `message` lists changes that were saved. So the developer reads the `message` before restoring anything. Suppose the code is `storage_not_attachable`: the bucket isn't activated, or `external_storage_id` doesn't name External Storage in the organization. Activate the bucket or correct the ID and resend, or contact the Anthropic account team if the `message` gives another reason.